The `agent` argument of `$client->beta->sessions->create` in the Anthropic PHP SDK identifies the existing agent that a Claude Managed Agents session uses. It accepts the plain ID, `$agent->id`, or a typed object built with `BetaManagedAgentsAgentParams::with()`, which carries the agent version as well as the ID. The `::with()` call below needs PHP SDK 1.0.0 or later, since earlier versions require `type:` on most such calls.

```php
// By ID
$session = $client->beta->sessions->create(
    agent: $agent->id,
    environmentID: $environment->id,
);

// Typed, with version
$session = $client->beta->sessions->create(
    agent: BetaManagedAgentsAgentParams::with(id: $agent->id, version: $agent->version),
    environmentID: $environment->id,
);
```